A web-hosting company triages server alerts with Claude, and its several Claude Console organizations have picked up different settings and special Anthropic arrangements along the way. The platform lead wants to add enterprise safeguards without finding a conflict halfway through.

Two compatibility limits apply to Enterprise Frontier Safeguards (EFS), which is in beta on Claude Platform. First, any organization with HIPAA readiness turned on can't get EFS, so the lead checks that setting for each candidate organization. Second, EFS can't be combined with some Anthropic access programs. The Cyber Verification Program is one that does combine with it. For the others, the step is to list which programs each organization uses and give that list to the Anthropic account team or Anthropic support.